**Q: What format do I use to store trigger test prompts for an Agent Skill?**

A JSON file works, with a name such as `eval_queries.json`. It holds your eval queries, which are realistic user prompts labeled by whether they should activate the skill. The file is an array of objects, and each object has a `query` string and a `should_trigger` boolean:

```json
[
  { "query": "I've got a spreadsheet in ~/data/q4_results.xlsx with revenue in col C and expenses in col D — can you add a profit margin column and highlight anything under 10%?", "should_trigger": true },
  { "query": "whats the quickest way to convert this json file to yaml", "should_trigger": false }
]
```

Set `should_trigger` to `true` for prompts where the agent ought to load the skill and to `false` where it ought to proceed without it. About 20 entries is the recommended size, with 8-10 of each kind.